**Q: My PHP admin panel shows each role's `name`. That's still the right field for RBAC roles in the Anthropic SDK, isn't it?**

Not anymore. Version 0.55.0 of the Anthropic PHP SDK (2026-10-06) added `display_name` to RBAC (role-based access control) roles and deprecated `name`. On 0.55.0 or later, switch your panel to `display_name`.

A later release changed role reads again: version 1.9.0 (2026-11-16) added `source` and error codes to the RBAC Role read endpoints. You need 1.9.0 or later for those, whereas `display_name` has been in the SDK since 0.55.0.